"Claude for Business Development Representatives" is a webinar from Anthropic, available on demand. Its subject is the set of Claude Cowork workflows that Anthropic's own business development team runs every week. Two people from Anthropic present it: John Albert, who works in Sales Development, and Taylre Duarte, who is Head of Global Sales Development.